# Adversarial verification in the math-olympiad skill

The math-olympiad skill (version 0.1.0) belongs to the math-olympiad plugin in Anthropic's GitHub repository anthropics/claude-plugins-official. It solves competition problems from the IMO, Putnam, USAMO and AIME by pure reasoning, with no tools. A second agent, the adversarial verifier, then attacks the finished proof. It works from specific failure patterns, in place of a generic instruction such as "check logic". When LaTeX is available, the skill produces a clean PDF after verification passes.

The skill lists "five things that change outcomes", and the first governs what the verifier may read. According to the skill, a verifier that sees the solver's reasoning is biased toward agreement. The solver's thinking is therefore stripped out before verification. The verifier starts in a fresh context, with none of the solver's history, and receives only the cleaned proof.

Another item on the list is a question to ask of any theorem being proved: "Does this prove RH?" RH is the Riemann hypothesis. The test specializes the theorem to the zeta function ζ, and if the resulting statement is a famous open problem, the proof has a gap. The skill rates this its most reliable red flag.

Two further items concern failure. If one gap shows up twice, the skill advises stepping back, since a case split may be obscuring a unified argument; in its words, "Three lines sometimes does what twelve pages couldn't." If no proof holds up, the skill says "no confident solution" and does not bluff. It aims for calibrated confidence on the ground that an answer which is wrong and confident is worse than an honest abstention.